**Welcome note for engineers joining after our move to Claude Team**

Our founder used to fund Claude API work with the credits from her personal Claude Max plan. We upgraded to a Team plan on Monday, and these points explain what you'll see in the Claude Console.

**The first week has no Team credits.** Upgrading from Max or Ultra to Team ends the link to the old plan. The Team credits have to be claimed by a Team owner, and that becomes possible only when the Team plan has been active for 7 days.

**The pool depends on seats.** Standard seats contribute $20 USD a month and Premium seats $100 USD, pooled into one balance. With two Premium seats and two Standard seats we start at $240 USD. A seat added for you mid-month raises the following billing month's credit and leaves the current one as it is. However many people we hire, the pool tops out at $500 USD.

**Our usage tier has a floor.** An organization linked to an eligible Max, Ultra, or Team plan is placed in at least the Start tier, and one with monthly credits over $200 USD is placed in at least Build. At $240 USD we qualify for Build once the link is made.

**Claude Code isn't paid from this pool.** The credits cover the Claude API, Claude Managed Agents, the Claude Agent SDK, and playground. If our organization holds only plan credits and you run Claude Code against it, you'll get:

```text
Credit balance too low · Add funds: https://platform.claude.com/spending/billing
```